**Creating and editing Claude Enterprise groups from code**

An integration that sets up a group for a new team, gives it a different name later, adjusts who belongs to it, and finally deletes it can do each step through the Admin API in a Claude Enterprise organization. The exception is a group that the identity provider provisioned through SCIM, which the API leaves untouched. All of these group writes depend on one permission on the Enterprise Admin API key, the scope named `write:rbac_groups`.